**Do I have to convert my old `.xls` files, XML exports and WebP screenshots before handing them to Claude's code execution tool?**

No conversion is needed for those three, since all are supported upload types. The code execution tool on the Claude API, which runs Claude's code in a sandboxed container, supports uploads in three groups:

| Type | Extensions |
| --- | --- |
| Data | CSV, Excel (.xlsx/.xls), JSON, XML |
| Images | JPEG, PNG, GIF, WebP |
| Text | .txt, .md, .py, .js, etc. |

Excel support covers both `.xlsx` and `.xls`. The text group lists examples and isn't exhaustive, and it includes source files such as Python and JavaScript scripts.